**A user enables an integration at turn ten**

Ten turns into a conversation, a user switches on an integration backed by an MCP server, and the application reaches that server through the Claude API's MCP connector. On models with preserved thinking, altering the original `tools` can invalidate the thinking produced so far, so the server's tools are appended in a system message. The request sends `mcp-client-2026-09-15` or `mcp-client-2026-11-21`, and `inline-tools-2026-09-15` alongside whichever one it picks; all are beta headers, and platform support needs checking. What the system message holds is a `tool_addition` block defining the server's `mcp_toolset`.